An invite object in the example response of the Claude API's List Invites endpoint (`GET /v1/organizations/invites`) has ten fields: `id`, `accepted_at`, `created_by`, `email`, `expires_at`, `invited_at`, `rbac_group_ids`, `role`, `status` and `type`. The `type` is `"invite"`, and `created_by` is a nested object with a `type` of `"user_actor"` and a `user_id`.

```json
{
  "id": "invite_015gWxCN9Hfg2QhZwTK7Mdeu",
  "accepted_at": "2019-12-27T18:11:19.117Z",
  "created_by": {
    "type": "user_actor",
    "user_id": "user_01WxYzAbCdEfGhJkMnPqRsTu"
  },
  "email": "user@example.com",
  "expires_at": "2024-11-20T23:58:27.427722Z",
  "invited_at": "2024-10-30T23:58:27.427722Z",
  "rbac_group_ids": [
    "string"
  ],
  "role": "admin",
  "status": "pending",
  "type": "invite"
}
```